Receiving `session.thread_idled` from Claude Managed Agents means a subagent thread is either waiting for input or paused because the session reached its budget cap. Only child threads emit it. If the whole session pauses at the cap, the endpoint can also expect a `session.status_idled` webhook, and the event stream's `session.status_idle` event carries `stop_reason: budget_reached`. The exception is when another thread is waiting on a tool ask: at the session level, that wait outranks the cap.